**Concurrent calls to Set Plugin Installation Setting**

Set Plugin Installation Setting, in the Plugins API for Claude Enterprise organizations, should be called one write at a time for any given Plugin. When several installation-setting writes for the same Plugin arrive at the same time, the server handles them one after another. It can answer some of them with `503` instead of applying them, which leaves those writes unapplied until they are sent again.